Kwame builds an onboarding dashboard for a staffing agency. Today the recruiters track invitations to the agency's Claude organization by hand, and they want the dashboard to show when a particular invitation was looked at.

Two activity types in Claude's Compliance API feed cover access to organization invites. `org_invite_viewed` records that an organization invite was viewed, and its `invite_id` string holds the tagged ID of that invite. `org_invites_listed` records that organization invites were listed, and it has no `invite_id` field.

```
GET /v1/compliance/activities?activity_types[]=org_invite_viewed&activity_types[]=org_invites_listed
```

Kwame attaches each `org_invite_viewed` record to a dashboard row by `invite_id` and shows `org_invites_listed` records in a separate general log. Both types include an `actor` and an optional `created_at`, so the dashboard can display who did the viewing or listing and when.